**Q: I remember Claude 3 Haiku fine-tuning on Bedrock never getting past the preview stage. Is that right?**

That belief is mistaken. Anthropic first announced fine-tuning for Claude 3 Haiku in Amazon Bedrock as a preview on July 10, 2024. It later added an update to that same announcement, dated November 1, 2024, saying that fine-tuning Claude 3 Haiku in Amazon Bedrock is generally available. So the feature moved from preview to general availability, and the update recording this carries a date just under four months after the original preview announcement.